To free up room in long runs, an agent that migrates build pipelines has old reasoning cleared out partway through. Cache hits on the conversation fall right afterward, while the tool definitions keep hitting as before.

That pattern is expected on the Claude API. When a thinking block, which holds Claude's reasoning, is dropped or cleared, prompt caching misses on messages from that block onward. Cached tools and the system prompt are kept. The position of the removed block therefore decides how much of the history misses. This agent uses interleaved thinking, which places blocks between tool calls, so a strip or a drop can invalidate more of the cache. The developer is trading context window space, which kept blocks consume, against a miss on the messages that follow the cleared block.